Which URL does each step of a Claude Platform OAuth (beta) flow call? Submitting the authorization parameters goes to `https://auth.claude.com/v1/oauth/par`, the pushed authorization request endpoint. Asking a person for approval happens at `https://auth.claude.com/oauth/authorize`, the authorization endpoint. Trading an authorization code uses `https://auth.claude.com/v1/oauth/token`, and revoking uses `https://auth.claude.com/v1/oauth/revoke`. Working with user profiles or making a request billed to a customer leaves that host altogether: those calls are Claude API requests to `https://api.anthropic.com`.